# Design note: what a resumed Claude Code session carries over

This note covers the case where Claude Code loads a conversation from its transcript, the local file that holds a session. Opening a background session that is still running is a different path, since no transcript is loaded there.

| State | On resume |
| :- | :- |
| Messages, tool calls, results | Restored |
| Model | Kept with `claude --resume` or `--continue`, apart from certain exception cases |
| Permission mode | Depends on how you resume |
| Goal | Carried over if still active when the session ended |
| Session-scoped scheduled tasks | Restored, with some exceptions |
| Background Bash and monitor tasks | Not restored |

**Compacted history.** After compaction, which summarizes earlier conversation, Claude picks up with the most recent compaction's summary, the messages it left unsummarized, and everything said since.

**Permission mode.** Claude Code restores the session's earlier mode when you resume from a terminal, without `-p`, in one of three ways: `claude --continue`, `claude --resume <session-id>`, or `claude --resume <name>` where the name matches one session. Certain exception cases apply, and the session picker, `/resume` and `claude -p` follow rules of their own. To replace the restored mode, pass `--permission-mode` or `--dangerously-skip-permissions`.

**Interrupted background work.** A background subagent, a background Bash command, or a workflow may have ended when the previous process did. Each one appears in the resumed transcript as a note saying it didn't finish. Plan to start again any background Bash or monitor task you still need, because resuming does not bring those back.